Linking billing is something developers can let eligible organizations do, provided the developer's customers use Claude Platform. Anthropic described this option on December 16, 2026 as an addition for developers who offer Claude as a sign-in option. It appeared in the beta announcement of Sign in with Claude, the feature through which users sign up or sign in with their Claude account.